**`path_patterns` and list limits in Claude Tag domain entries**

`path_patterns` is a list of RE2 regular expressions inside a domain entry's `match` object, compared with a request's decoded path. Two limits apply to it. Like every list in `match`, including `ports` and `methods`, it must contain 1–100 items. Each pattern in it must also be 1–1,024 bytes long. The Claude Tag API, a beta for Claude Enterprise organizations only, rejects a request outside either range with `400` and no error code.